`null`, when a schema allows it, gives Claude Opus 5.6 a way to handle a value that the input text doesn't contain. Making the field optional is the other fix. Without either one, a schema used for structured outputs or strict tool use forces a value, and Claude Opus 5.6 can invent it or fail to match the schema. Retrying might not help in this situation. A prompt that tells the model to answer `null` needs a schema that permits it, such as this one:

```json
{"anyOf": [{"type": "string"}, {"type": "null"}]}
```